Leila develops a language-exchange site on the Zoom Video SDK for Web, and individual recording is enabled for its sessions. She wants to know when to put a yes-or-no prompt in front of a participant, and how to learn who said what.

When individual recording is enabled, participants must consent, and the SDK signals this with the `individual-recording-change` event. Its payload carries `state` and `userId`. 'Ask' means the host is asking the user to accept individual recording, while 'Accept' and 'Decline' report that a user accepted or declined. The cloud recording guide in the Zoom plugin from Anthropic's knowledge-work-plugins repository handles all three:

```javascript
client.on('individual-recording-change', (payload) => {
  const { state, userId } = payload;

  switch (state) {
    case 'Ask':
      showRecordingConsentDialog();
      break;
    case 'Accept':
      console.log('User', userId, 'accepted recording');
      break;
    case 'Decline':
      console.log('User', userId, 'declined recording');
      break;
  }
});
```

Leila opens her prompt on 'Ask' and reads `userId` on the answers.